**Replacing a hand-kept history**

Olu runs operations for a chain of bike shops. Each time the team's deployed inventory agent executes, someone is supposed to add a row to a shared spreadsheet. Rows get overwritten or forgotten, and Olu wants a lasting record of an individual execution.

Claude Managed Agents has such a record. The Claude API's beta Get Deployment Run endpoint returns a `BetaManagedAgentsDeploymentRun` object, which is a persistent, append-only record of a single deployment execution. One object corresponds to one execution.

Olu's developer fetches it with `GET /v1/deployment_runs/{deployment_run_id}`, supplying the run's unique identifier and the header `anthropic-beta: managed-agents-2026-04-01`.

The record covers less than some spreadsheet columns did. It states whether creating the session succeeded or failed, and it does no session lifecycle tracking, so notes about how a session progressed have to come from elsewhere.